**I want my Python setup script to echo the web tool config of the Claude Managed Agents agent it just made. What do I loop over?**

Loop over `agent.tools` on the object that `client.beta.agents.create` returns, and pick out the tool whose `type` is `agent_toolset_20260401`. That toolset's `configs` holds the per-tool entries, such as those for `web_search` and `web_fetch`. Convert each entry with `to_dict()` and dump the list as JSON:

```python
import json

client = Anthropic()

agent = client.beta.agents.create(
    name="Research Agent",
    model="claude-opus-5-6",
    tools=[
        {
            "type": "agent_toolset_20260401",
            "configs": [{"name": "web_search", "allowed_domains": ["arxiv.org"]}],
        }
    ],
)

for tool in agent.tools:
    if tool.type == "agent_toolset_20260401":
        print(json.dumps([config.to_dict() for config in tool.configs], indent=2))
```

The `indent=2` argument makes the output easy to read when you compare it with the domain lists you sent.